**`meetingRegistrantStatus` and the registration question operations**

`meetingRegistrantStatus` is the Zoom Meetings API operation that updates a registrant's status, and it uses `PUT`. Two neighbouring operations handle registration questions on a different sub-path: `meetingRegistrantsQuestionsGet` lists them with `GET`, and `meetingRegistrantQuestionUpdate` updates them with `PATCH`. The Zoom plugin's Meetings inventory in anthropics/knowledge-work-plugins places all three under the Invitation & Registration tag.

```
PUT   /meetings/{meetingId}/registrants/status      meetingRegistrantStatus
GET   /meetings/{meetingId}/registrants/questions   meetingRegistrantsQuestionsGet
PATCH /meetings/{meetingId}/registrants/questions   meetingRegistrantQuestionUpdate
```